**Previews and voice features that persist after a mobile block**

A blocked member's phone may keep showing push notifications with short previews of Claude's responses, along with iOS Live Activities. A voice call in progress can run on for up to about an hour until it ends. Dictation and read aloud occasionally function in Claude for iOS and Android, and those two features plus new voice calls may remain available in Claude Duet's mobile apps. All of these are current limitations of Mobile app restriction on Team and Enterprise plans.